# Pre-launch checklist for a custom tool integration on Claude Platform

Custom tools are tools that your team defines for Claude to call. Work through these checks before release.

**Model.** Every Claude model supports custom tools, so Claude Haiku 5.5 and Claude Opus 5.6 both qualify.

**Platform and product.** The Messages API offers custom tools on all seven platforms. Managed Agents offers them on four: the Claude API, Amazon Bedrock, Claude Platform on AWS, and Claude Models on Google Cloud (Anthropic managed). A deployment on Microsoft Foundry, Amazon Bedrock (bedrock-runtime), or Claude Models on Google Cloud (Google managed) uses them through the Messages API only.

**Event handling, for Managed Agents.** Confirm that each tool is declared on the agent with `type` `"custom"`, that your code listens for `agent.custom_tool_use` events, and that it answers an allowed call with `user.custom_tool_result`.

**Parameter spelling, for the Messages API.** The setting that controls tool calling is `tool_choice`. Java and PHP code writes `toolChoice`, while C# and Go code writes `ToolChoice`.

**Option in use.** Record which of the four each request sends:

- `auto`: Claude decides whether a call is needed.
- `any`: a call is mandatory, and Claude selects the tool.
- `tool`: the tool you name is mandatory.
- `none`: tool calls are off.

The two mandatory options return a 400 error on Claude Fable 5.2 and 5.1, Claude Mythos 5.2 and 5.1, Claude Opus 5.6 and 5.5, and Claude Sonnet 5.6 and 5.5.

**Prompt caching.** Find every place where `tool_choice` differs between consecutive requests, such as a final turn sent with `none`. Each change invalidates the cached messages, although tool definitions and the system prompt stay in the cache.